# Help desk template: telling a Claude Enterprise member what a sign-out changed

After an administrator runs the beta Admin API sign-out for a Claude Enterprise member, that member will notice several changes. The Python SDK call is short and sends the required beta header itself:

```python
client = anthropic.Anthropic()

user = client.beta.organization.users.sign_out("user_01AbCdEfGhIjKlMnOpQrSt")
```

A help desk can adapt the notice below.

> We have signed your Claude account out on all browsers and devices. You keep your seat and role, and you can sign in again now.
>
> **Trusted devices.** Any browser, computer, or phone that you registered as trusted for sensitive actions needs to be registered again, one by one.
>
> **Apps.** Claude Code, third-party apps, and any other app holding an OAuth token issued for our organization will ask you to sign in. This almost always happens at once and takes an hour at most.
>
> **Two-step verification.** Browsers where you chose to skip Claude's second step should ask for it again at your next sign-in.
>
> **Notifications.** Claude should stop sending push notifications to your phones, desktop apps, and browsers. That usually takes under a minute, and in rare cases longer.
>
> **Unchanged.** Computers that you linked to Cowork are still linked, and nothing already stored on your devices was deleted.

The word "should" in two of those items is deliberate. A 200 response does not confirm that the record of skipped two-step browsers was cleared, and it does not confirm that the push-notification registrations were removed. The removal of those registrations runs asynchronously, so staff have no basis in the response for promising that notifications have already stopped.